A backend developer at a news aggregator is building a thin HTTP wrapper for an administrative call that enables a workload identity federation rule in a workspace. He has to decide which Anthropic-specific headers to mark as mandatory in his function signature and what types they carry.

For the Claude API's Add Federation Rule Workspace endpoint, `POST /v1/organizations/federation_rules/{federation_rule_id}/workspaces` in the beta organization API, two such headers exist and both are optional. `anthropic-version` is a string, sent for example like this:

```
anthropic-version: 2026-10-21
```

`anthropic-beta` is an array of AnthropicBeta values. His wrapper can expose the first as an optional string and the second as an optional list. Authentication is a separate matter and is required: an OAuth access token with the `org:admin` scope, not an Admin API key.